Kwame, a workplace-tools administrator, added up each employee's use of Claude in Slack and got a smaller total than the organization-wide figure. He assumed a page of results had gone missing.

The gap has another likely cause. In List User Activity (`GET /v1/organizations/analytics/users`, Claude Enterprise plan, API key with the `read:analytics` scope), `claude_tag_metrics` reports Claude Tag activity in Slack only for a user who has linked a Claude account. Slack users without a linked account show up solely in the `/summaries` Claude Tag counts, so the per-user rows do not add up to those counts. Kwame should use the rows to see what linked individuals did and `/summaries` when he wants unlinked users included. On deployments that do not offer Claude Tag reporting, `claude_tag_metrics` is left out of the response altogether.